**I sit on a nonprofit board and always look at overhead first. Am I right that Montgomery County Food Bank kept its overhead at around 4% while using Claude?**

Yes, that matches what Anthropic's case study on the Texas food bank says. Lower operating costs let Montgomery County Food Bank deliver more food while holding overhead near 4%. The same case study notes that 96% of donations go directly to programs. Among the operating savings it reports is a fall in biweekly driver and warehouse associate overtime from 99 hours to 11, which President and CEO Scott Burns attributed in large part to a shift analysis that Claude supported.